**Q: Honestly, some of our advisors answer clients on WhatsApp or from their own phones. What does the compliance checklist in Claude for Financial Advisors say about that?**

A: It calls these off-channel communications, meaning business communications sent by personal text, WhatsApp or personal email that the firm's archive does not capture. The SEC compliance checklist in Anthropic's Claude for Financial Advisors plugin, a July 2026 snapshot, describes them as a major SEC enforcement focus and cites a multi-billion-dollar sweep across broker-dealers and registered investment advisers (RIAs). Its instruction, listed under books and records (Rule 204-2), is that all business communications must occur on approved, archived channels.